Editors at a trade magazine share a house-style note with their copy-editing agent. To track authorship, the developer asks everyone, agent included, to sign each edit at the bottom of the file, and the signatures are often missing.

Claude Managed Agents memory stores (public beta) record authorship outside the text. Each mutation to a memory, one text file in the store, creates an immutable memory version. Every version carries `created_by`, an actor object whose `type` is `session_actor`, `api_actor` or `user_actor`. A Python loop shows it next to each change:

```python
for v in client.beta.memory_stores.memory_versions.list(store.id, memory_id=mem.id):
    print(v.id, v.operation, v.created_by.type)
```

Redaction, which scrubs the content from a historical version, is attributed too. Once a version has been redacted, it also records `redacted_at` and `redacted_by`, so the history shows both who wrote the version and who later cleared it.